`CLAUDE_CODE_SUBAGENT_PROMPT_CACHE_TTL` is an environment variable that chooses the prompt cache TTL (time to live) for Claude Code requests made outside the main conversation. Subagents, workflows, and background work are examples. Claude Code accepts exactly two values, `5m` and `1h`. Keep in mind that the API bills 1-hour cache writes at a higher rate. The variable requires Claude Code v2.1.242 or later.

```bash
export CLAUDE_CODE_SUBAGENT_PROMPT_CACHE_TTL=1h
claude
```